Marta runs internal communications at a logistics company. The onboarding guide that used to appear first among the company's shared Claude artifacts has dropped from that spot, and she wants to know whether someone took it down on purpose.

The Compliance API activity feed records this kind of change as `claude_artifact_organization_pin_updated` (the `ClaudeArtifactOrganizationPinUpdated` object). An organization pin makes members see an artifact first among the organization's shared artifacts, and the activity is written when a pin is added or removed. A developer on her team can filter for it:

```http
GET /v1/compliance/activities?activity_types[]=claude_artifact_organization_pin_updated
```

The `action` field is `"pinned"`, `"unpinned"` or `"unspecified"`, and `actor` shows who made the change. An `"unpinned"` entry for the guide explains its lost position. It does not mean that anyone lost access, because pinning does not change who can open the artifact.